**Q: As I understand it, a "backup vault" in Ankra is just an S3-compatible bucket. Have I got that right, and which part of the Ankra plugin for Claude deals with it?**

A: You have it right. Backup vaults are the S3-compatible buckets that cluster backups and migration data move through. In the Ankra plugin, the skill that deals with them is `ankra-backups`, which protects stateful stacks into a backup vault and restores from it. For the vaults themselves, the skill uses:

```
ankra backup vaults
```

Migration data moves through these buckets as well as backups, so a vault serves both purposes.